The staging environment at a ski resort is free for one hour tonight, and the engineer behind its Claude-powered guest-messaging bot needs to know whether 240 test conversations will fit. His gut says yes.

For an eval of an app built on the Claude API, run time is measured and never guessed. The engineer runs a pilot of M cases through the real runner, times it end-to-end, and scales the result to the full set of N cases:

```
(pilot wall-clock) × (N cases / M pilot cases)
```

Suppose a pilot of 12 conversations takes 4 minutes from start to finish. The full set then comes to 4 × (240 / 12) = 80 minutes, which overruns the hour. He can now book a longer window on the strength of a measured figure.